Installing an artifact as an app was a beta feature that Claude Desktop v18.19841.1 (2026-12-01) added on macOS and Windows. It gave the artifact its own window and its own icon. On Enterprise plans, an owner had to turn the feature on before people could use it. IT admins could turn it off on a computer with settings in the policy templates. Third-party deployments of Claude Desktop, which use a third-party provider, did not get the feature.